**Q: I copied the one-tool loop from Anthropic's agent tutorial. Is `disable_parallel_tool_use` something I set once at the start, or on each call?**

The tutorial's single-tool Python loop sets it on each call. The `tool_choice` argument containing it appears on the opening request and on every request made inside the `while` loop:

```python
response = client.messages.create(
    model="claude-opus-5-6",
    max_tokens=1024,
    tools=tools,
    tool_choice={"type": "auto", "disable_parallel_tool_use": True},
    messages=messages,
)
```

Note how that version reads Claude's tool request. It takes only the first `tool_use` block from a response:

```python
tool_use = next(block for block in response.content if block.type == "tool_use")
```

Since `next(...)` stops at the first match, this loop runs a single tool call per pass. The tutorial's multi-tool loop differs: it omits `tool_choice` and iterates over every `tool_use` block.